Anthropic's guide to retrying refused batch requests, which covers finding refusals in a Claude Message Batch and sending them to another model in a second batch, names twelve supported models. Claude Fable contributes `claude-fable-5`, `claude-fable-5-1` and `claude-fable-5-2`. Claude Mythos contributes `claude-mythos-5`, `claude-mythos-5-1` and `claude-mythos-5-2`. The Opus entries are `claude-opus-5`, `claude-opus-5-5` and `claude-opus-5-6`. Sonnet has two, `claude-sonnet-5-5` and `claude-sonnet-5-6`, and Haiku has one, `claude-haiku-5-5`.